**A blank rectangle where an MCP app widget should be**

An empty box in the chat with nothing logged in the main console is the typical sign of a widget failing silently. The place to look is the devtools console belonging to the widget's iframe, not the one for the main page. The cause ranked #1 for such silent failures is a violation of the iframe's Content Security Policy, or CSP. That ranking and the debugging tip come from the build-mcp-app skill in the mcp-server-dev plugin of Anthropic's claude-plugins-official repository.